**Q: In plugin-dev's context-aware command example, what does a TypeScript project get asked versus a Python one?**

The context-aware example Claude Code slash command, in the interactive-commands reference of the plugin-dev plugin's command-development skill, detects the project's language and then uses AskUserQuestion, the tool that presents choices to the user, to ask a matching question.

A TypeScript project is asked "Which TypeScript features should we enable?" The options are Strict Mode (maximum type safety), Decorators (experimental decorator support) and Path Mapping (module path aliases).

A Python project is asked "Which Python tools should we configure?" The options are Type Hints (mypy for type checking), Black (code formatting) and Pylint (linting and style).